**Two parts of the request change in a computer use upgrade**

One edit touches the HTTP headers and the other touches the request body when a Claude API desktop agent leaves `computer_20251124` or `computer_20250124`. In the headers, the computer use beta value (`computer-use-2025-11-24` or `computer-use-2025-01-24`) goes away. In the body, an entry such as this one is rewritten:

```json
{
  "type": "computer_20251124",
  "name": "computer",
  "display_width_px": 1024,
  "display_height_px": 768,
  "display_number": 1
}
```

Every line below `type` must be removed, along with `enable_zoom` if it was set, because the new version refuses those fields. The `type` value itself becomes `computer_toolset_20260801`.